Every Monday a grants coordinator at a nonprofit downloads the latest budget notes and program reports from the shared Google Drive and attaches them to a chat with Claude. By midweek colleagues have edited half of them, and his copies are stale.

Anthropic uses a case like this as its example of the Model Context Protocol (MCP), the open standard that connects AI assistants to external systems. In the guide "Skills explained," published March 5, 2026, a company connects Claude to its Google Drive via MCP. Claude can then search documents, read files and reference internal knowledge with no manual uploads. According to the guide, the connection persists and updates automatically. For the coordinator, connecting the Drive through MCP takes the place of the weekly downloading and attaching.